**Should an Agent Skill description mention file extensions, or is that overkill? And what about Skills that aren't tied to a file type?**

Mention them. Key terms belong in the "Use when" clause of the `description`, which Claude reads to select a Skill. This Excel example names `.xlsx` alongside broader terms:

```yaml
description: Analyze Excel spreadsheets, create pivot tables, generate charts. Use when analyzing Excel files, spreadsheets, tabular data, or .xlsx files.
```

Where no file type applies, describe the user's request instead, as this commit helper does:

```yaml
description: Generate descriptive commit messages by analyzing git diffs. Use when the user asks for help writing commit messages or reviewing staged changes.
```